### Any published promise on how long a Claude model stays up?

**Question.** Drafting next year's roadmap. Need something citable about model retirement, not a guess. Link?

**Answer.** Cite the Model deprecations page on Claude Platform: https://platform.claude.com/docs/en/about-claude/model-deprecations. Retirement commitments for Claude models are published there. As an example of what such a commitment looks like, Claude Sonnet 5.5 was released on September 28, 2026, and its retirement is listed as not sooner than September 28, 2027. Read that wording literally when you plan: it names the earliest date the model could be retired, not a scheduled shutdown day. For any other Claude model on your roadmap, look up its commitment on the same page instead of assuming it matches Claude Sonnet 5.5.